**`claudeCode.attachSelection` in VS Code**

`claudeCode.attachSelection` is a VS Code setting for Claude Code, added in version 2.1.300 on October 14, 2026. Its purpose is to stop text that you have selected in the editor from being added to your messages. The release listed it as a VS Code addition, so it concerns Claude Code as used in that editor.

```text
claudeCode.attachSelection
```